**Two messages that can appear while adding plugins**

Two postdocs sharing an office both try to equip Claude for their research on the same afternoon. Wei gets a notice that only part of the installation went through. Amira is told that one item can't be added from where she is.

Both are adding the plugins for Claude Science, which is in beta and needs a paid Claude plan, and each message has its own response. Wei's reads **Some plugins couldn't be added**. He should go to claude.ai/science, where he can check which plugins are on.

Amira's reads **A plugin can't currently be added here**. The fix for that one is to open Claude on her computer.